**Session start with and without a telemetry provider**

A session start should send exactly one thing to `$.telemetry`, the row reporting the configured mode, when a provider for that noun is present, and should proceed unchanged when there is none. Both situations are tested: one with a provider seated by the test, and one without. The checks are part of `tests/register.test.ts`, which covers the default mode `claude-md-or-agents-md` of agents-md, the Claude Code mod that loads `AGENTS.md` as project instructions.